To get Claude's thinking into the prompt cache on the Claude API, place the cache breakpoint on a block that comes after the thinking; the earlier thinking is then cached along with that block. Marking the thinking block itself doesn't work. The field for the breakpoint is `cache_control`, and adding it to a thinking block produces a 400 `invalid_request_error`:

```text
messages.{i}.content.{j}.thinking.cache_control: Extra inputs are not permitted
```